**Asking Claude Code for a visual page**

To get a chart, an annotated diff, or a comparison as a web page from Claude Code, describe in everyday words what you want to see, or mention the feature by name:

```text
Build a dashboard artifact of last week's deploy failures by service and keep it updated as you investigate.
```

Sometimes no request is needed, because Claude can decide to publish a page unprompted when the output lends itself to one. Whichever way it starts, the result is an artifact, a live page on claude.ai.